**Why does the sample keep a global set of tasks?**

*Reading the Python webhook handler for Claude Managed Agents self-hosted workers (beta), I see a module-level `inflight` set. Is it just bookkeeping?*

It's the list of what to cancel at exit. Each work task joins the set when it's created and leaves it on completion through a done callback, so the set holds only unfinished work:

```python
inflight: set[asyncio.Task[None]] = set()

async def shutdown() -> None:
    for task in inflight:
        task.cancel()
    await asyncio.gather(*inflight, return_exceptions=True)

# In the request handler, after creating the work task:
inflight.add(task)
task.add_done_callback(inflight.discard)
```

`shutdown()` cancels whatever remains and then awaits those tasks. That gives an in-flight work item time to upload changed memory files and remove its store directories before the process exits. Await it from your host's shutdown hook.